**Worked example: preparing a productivity report on Claude Code usage**

Suppose an engineering manager is asked how much the team uses Claude Code and what its development activity looks like. The manager turns to the Claude Code ROI Measurement Guide, a guide to measuring return on investment (ROI) that is hosted in the GitHub repository anthropics/claude-code-monitoring-guide.

The manager first picks the numbers. For the question about activity, the guide tracks three productivity metrics: PR (pull request) count, commit frequency and session duration. For the question about uptake, its team analytics cover usage by developer and adoption rates.

Next comes the report itself. Automated reporting in the guide integrates with Linear to produce productivity reports, and two files in the repository support it. To see what a finished report looks like, the manager opens `sample-report-output.md`, which contains example automated reports. To generate a report for the team, the manager uses `report-generation-prompt.md`, the prompt template for productivity reports.

A colleague then asks where the approach comes from. The manager can answer that the author is Kashyap Coimbatore Murali and that, according to the repository's README, the guide rests on real-world implementation experience.

Finally, imagine that the manager finds a way to improve the guide while doing this work. The README welcomes such contributions: anyone with additional insights or improvements is invited to "create an issue / PR".